**Q: Our execs ask the same budget questions over and over. In the Claude Agent SDK, can I give them a short command that also steers the agent toward my finance specialist?**

Yes, a custom slash command can do that. A slash command is a predefined prompt template, stored as a markdown file in `.claude/commands`, that expands into a full prompt when a user types the shorthand. The expanded prompt can guide the main agent to invoke a subagent.

In the Claude Cookbook's chief of staff example for the Python SDK, `/budget-impact` expands to a prompt that guides the agent to the financial-analyst subagent defined in `.claude/agents`. A user's query starts like this:

```
/budget-impact hiring 3 senior engineers.
```

Slash commands are user-facing shortcuts and add no new agent capabilities. Delegation itself happens through the Agent tool, and an explicit `setting_sources` list must include `"project"` to load the commands.